The tool `description` fields in the Claude Cookbook tutorial on Programmatic Tool Calling (PTC) for the Claude API (November 24, 2025) spell out valid values and business rules. The `get_team_members` description lists the available departments: engineering, sales and marketing. The `get_expenses` description names the categories 'travel', 'lodging', 'meals', 'software', 'equipment', 'conference', 'office' and 'internet', and it flags one rule:

```
IMPORTANT: Only expenses with status='approved' should be counted toward budget limits.
```